# Anti-pattern: using Claude Tag responses as a health check

**The pattern.** A nightly job reads each Slack channel through the Claude Tag API, sees values in `model` and `environment_id`, and marks the channel healthy. The API is in beta under the header `experimental-claude-tag-2026-10-21` and is available only to Claude Enterprise organizations.

**Why it misleads.** Both settings are validated at the moment they are written and not afterward. If the model or the environment changes later, responses go on returning what was stored. A populated field shows that the value was once accepted, not that nothing has changed since.

**What a write does check.**

- `model`, the default for new and running sessions, must be a model ID or a model line such as `opus` that the organization can use with Claude Tag.
- `environment_id`, which decides where sessions run, must name an active environment (an `env_` ID) or a self-hosted runner pool (a `ccpool_` ID). A restricted pool is subject to separate rules. The field is `environmentId` in Java, `environmentID` in PHP and `EnvironmentID` in C# and Go.

**How a write can fail.** An environment or pool that your organization doesn't have produces `404`. An archived environment produces `400`. If another change lands while your request is running, the API can answer with a `409` conflict error, and in that case it usually stored no setting. An organization owner can change the same six settings in Claude Tag settings in claude.ai, so your job may not be the only writer.

**A better approach.** Treat the returned values as a record of configuration. When your team archives an environment, find the channels and workspaces that store its ID and update them as part of that work.